Adspirer Retail Media Ads is a plugin listed on the Claude marketplace at claude.com. It acts as a retail media agent, meaning an agent that plans, launches and optimizes retail advertising campaigns, and it covers two platforms: Amazon Ads (also called Amazon Advertising) and Walmart Connect. The plugin's listing describes it as "an AI performance marketer for retail advertising that works like a member of your team."